Consistently fast response times, high uptime, and excellent documentation and SDKs were the qualities one engineer cited when explaining a meeting intelligence company's preference for Anthropic. In the engineer's words, "Anthropic is the undisputed winner for us because Claude allows us to serve our users without any interruptions or delays." The statement comes from Yalin Gunayer, AI Engineer at tl;dv, as quoted in the Claude case study on that company.